**Q: I just became an organization owner in Claude for Government and noticed something called Ask Claude in the admin portal. What is it for, and can it fix settings for me?**

Ask Claude is a panel in the Claude for Government admin portal where administrators put questions to Claude. It covers two subjects: Claude for Government itself, and your own deployment. You might ask what a particular setting does, or which members are near a usage limit.

It won't fix settings for you. In Ask Claude, Claude can read parts of your deployment, but it can't change anything. If an answer suggests adjusting a setting, making that change is up to an administrator.